A dashboard that Tomás built for a logistics team shows one status sentence per running job. The sentence appears for jobs that call the warehouse's MCP (Model Context Protocol) server in the background, but it stays blank for every subagent, and he suspects a bug in his rendering.

His rendering is fine. In the TypeScript Agent SDK, the optional `summary` field of a `task_progress` message (`SDKTaskProgressMessage`) has two different origins. For a backgrounded MCP tool call, it holds the latest progress that the MCP server reported, and no option governs it. For a subagent task, it holds a progress summary written by a model, and it is filled in only when the `agentProgressSummaries` option is enabled.

Tomás enables `agentProgressSummaries` to get text for his subagent rows. Because `summary` remains optional, he shows the always-present `description` whenever it is missing:

```typescript
const statusLine = message.summary ?? message.description;
```